During a planned migration, the escalations channel at a web hosting company fills with expected noise. Luis, the incident coordinator, wants Claude to stop replying to every post for the afternoon while remaining available for the odd thread that needs it.

The Claude Tag setting for this is Respond automatically. With it turned off for the channel, escalations reach Claude only when someone tags Claude in their thread. Luis switches it off, and agents tag @Claude on the few escalations they want triaged.

There is a consequence to plan for. An untagged escalation does not reach Claude while the setting is off, so Claude does not triage it or mention the P1 contact about it. That lasts until the setting is turned back on, which anyone in the channel can do once the migration ends.